Before she approves a sprint, product manager Hana wants to know what her team could do with a feature that turns one uploaded recording into text right away.

The partner-built Zoom plugin for Claude answers this in its `scribe` skill. On-demand transcription uses Zoom Scribe's fast mode, meant for a user who uploads one file and expects a transcript immediately; the developer's backend calls `POST /aiservices/scribe/transcribe` and returns transcript JSON. The skill lists four common downstream uses for that output: post-call summaries, ticket enrichment, searchable clip libraries, and internal review or handoff notes.

Hana can map those uses onto her backlog. The help desk could enrich tickets with call text, the marketing group could search its clips, and an account manager passing a client to a colleague could work from handoff notes.